**Q: Some datums on my geometry estimate say `stated` and others say `inferred`. I take it `inferred` means the drawing didn't identify the feature and I'll be asked about it?**

Yes, that reading is accurate. In the `rfq-to-quote` skill of Claude for Manufacturing, a datum is marked `stated` when the drawing identifies its feature. When the drawing references a datum in a feature control frame without identifying which feature it is, Claude assigns the datum from the dimension scheme and marks it `inferred`.

Every inferred datum becomes a question at Gate 3, the point where the estimator reviews the draft geometry estimate before hours can be derived from it, so each such assignment is shown to the estimator.